# The Life of a Dream, Stage by Stage

In the Claude API's beta Dreams feature, a dream is an asynchronous job that reorganizes a memory store using past sessions. Its status (`BetaDreamStatus`) shows where it is in its lifecycle. At any stage, this request fetches the dream by ID and shows its status, its output memory store, and its token usage:

```
GET /v1/dreams/{dream_id}
```

**While `pending`.** The token counts in `BetaDreamUsage`, which record the tokens the dream has used so far, are all zero.

**While `running`.** The usage counts update during this stage, so two fetches of the same dream can show different numbers.

**At a final status.** Three statuses end the lifecycle: `completed`, `failed`, and `canceled`. A dream that reaches any of them keeps it, because its status doesn't change again. Two of these endings carry a further detail:

- For a `failed` dream, the failure detail comes as a `BetaDreamErrorObject`.
- For a dream that was canceled, the token counts are not necessarily settled. They can keep changing after the cancel.

**After the end.** A dream in any of the three final statuses can be archived:

```
POST /v1/dreams/{dream_id}/archive
```

Archiving hides the dream from the default list of dreams.